The `between_tools` thinking type makes Claude Sonnet 5.5 respond without thinking first, and it is the value to send for this purpose instead of `"disabled"`. It works when effort, the token-spending setting in `output_config.effort`, is `low`, `medium` or `high`. At `xhigh` or `max` it returns a 400 error, so those levels should use adaptive thinking, the default. The Messages API arguments in Python:

```python
thinking={"type": "between_tools"},
output_config={"effort": "medium"},
```